**`MyBrowser(backend, url_policy=url_policy)`**

`MyBrowser(backend, url_policy=url_policy)` attaches a URL policy to a Python driver for Claude's beta browser toolset. `MyBrowser` is your subclass of `BetaAbstractBrowserToolset20260801`, `backend` operates the browser, and the policy goes in at construction. Python splits the two imports that a policy needs across modules, whereas TypeScript takes both from `@anthropic-ai/sdk/helpers/beta/toolsets` and writes `new MyBrowser(backend, { urlPolicy })`. `is_allowed` is your own URL test.

```python
from anthropic.tools import ToolError
from anthropic.tools.browser import BetaURLContext

def url_policy(context: BetaURLContext, url: str) -> None:
    if not is_allowed(url):
        raise ToolError(f"blocked: {url} is not on an allowed host")

browser = MyBrowser(backend, url_policy=url_policy)
```